Three actions on a customer-managed key (CMEK) differ in reversibility on Claude Platform. Revoking and disabling can be reversed, by re-enabling the key or restoring Anthropic's access to it. Deleting can't be undone. The CMEK is the key in your key management service that encrypts your data, and once a revoked or disabled key stops working, Anthropic can't decrypt the protected data until you take one of those reversal steps.